Halfway through a long refactor in VS Code, Diego has to leave for the train. His habit has been to jot down where things stood and pick the thread up the next morning, though he would happily keep steering Claude from his phone on the ride home.

The Claude Code extension for VS Code gained a command for this in version 2.1.79 (March 18, 2026): `/remote-control`. It bridges the session to claude.ai/code, so the same work can be continued from a browser or a phone. Diego types the command in his VS Code session:

```
/remote-control
```

He can then open claude.ai/code on his phone and carry on. That release also gave VS Code session tabs AI-generated titles based on the first message.